**Q: I'm in sales and new to this. If an NDA needs real redrafting, will the commercial-legal plugin's NDA triage write the new language for me?**

It's told not to. The nda-review skill in Anthropic's commercial-legal plugin has an output rule called the "complexity filter." If fixing an issue would require drafting new language, restructuring a clause or inserting substantive new provisions, Claude is instructed not to attempt it and to write this line instead:

```
Section [X] — route to Legal for review.
```

The Executive Summary, the short block near the top of the triage report, is limited to simple, mechanical actions: strike, delete, or replace a word or phrase. An edit such as "Strike non-solicit clause (Section 6)" is the kind of action that belongs there.